# Worked example: tracing Claude Tag environment selection

An organization using Claude Tag in Slack has configured these environments, which supply a session's setup script, variables, and network access level:

| Where it's chosen | Environment |
| :- | :- |
| **Slack** page (whole organization) | `general` |
| Engineering workspace | `eng` |
| Channel rule `inc-*` on Engineering | `incident` |
| Channel `#data` | `analytics` |

At session start, Claude takes the first environment found among the channel's setting, a matching workspace channel rule, the workspace's setting, a matching rule for all workspaces, the **Slack** page setting, and the organization default. None of these channels has a guest.

**`#data`** has its own setting, so it runs on `analytics`.

**A public code channel started from `#data`**, meaning a channel dedicated to one piece of work, has no setting of its own. It takes the setting of its originating channel and also runs on `analytics`.

**`#inc-4021`** in Engineering has no setting, matches `inc-*`, and runs on `incident`.

**`#inc-partner`**, a Slack Connect channel in Engineering, matches the pattern too. Slack Connect channels don't use rules, so the rule step is skipped and the workspace's `eng` applies.

## Two variations

Suppose the Owner changes Engineering's setting to a self-hosted environment limited to some members. The `inc-*` rule can't replace such an environment, so new sessions in `#inc-4021` start on the self-hosted one, not on `incident`.

Suppose that self-hosted environment is then deleted while Engineering still points to it. The rule doesn't step in here either. New sessions in `#inc-4021` can't start until the workspace's **Environment** setting is changed.